**Watching an agent use its memory in Claude Managed Agents**

To observe when an agent opens or changes a file in a mounted memory store (the beta feature that carries documents across sessions), follow the session's event stream. Since Claude Managed Agents gives the agent access to the mount through its standard toolset, that activity looks like regular tool activity. Any tool that reads from or writes to the mounted directory shows up as the usual pair of events, `agent.tool_use` and `agent.tool_result`.